The lifecycle rules on a customer-owned Google Cloud Storage bucket for Enterprise Frontier Safeguards (EFS, in beta) are what remove Sealed Safety Data from it. These rules belong to the bucket itself, and they delete each object of Sealed Safety Data after it is 28 days old. An organization using such a bucket must not change them.